The Databricks connectors in Claude take two stages to become usable for a person in an organization. First, an organization owner adds them under Organization settings > Connectors. After that, each individual user connects each one from their own connectors. Because the Functions Server, AI Search Server and Genie Agent Server are separate connectors, the user's step applies to each of them.